**Handwritten or generated: tool schemas in three Claude SDKs**

Whether a developer spells out a tool's JSON schema depends on the language. The tool runner, a beta helper that loops through tool calls automatically, generates it in two of these SDKs: Java works from an input class carrying annotations such as `@JsonPropertyDescription`, and Go uses reflection on a struct whose fields have `jsonschema:` tags. Porting such a tool to C# changes the job, because the documented pattern there lists every property by hand. The place for that list is the `InputSchema` of the `BetaTool` definition.

```csharp
InputSchema = new InputSchema
{
    Properties = new Dictionary<string, JsonElement>
    {
        ["b"] = JsonSerializer.SerializeToElement(new { type = "number" }),
    },
    Required = ["b"],
},
```